Before building queue monitors or stop scripts for self-hosted workers, note how Claude Managed Agents treats data and where it runs. A transcript remains until you delete it, since a session is a stateful resource. Zero data retention (ZDR) eligibility extends only to self-hosted Managed Agents under Legacy ZDR. Claude Models on Google Cloud (Anthropic managed), Claude Platform on AWS and the Claude API each carry the feature in beta, and the beta header is `managed-agents-2026-04-01`.